**Name or role on the floor layout confirmation**

The floor-view setup in the Claude for Manufacturing `daily-production-report` skill needs a name or role to put on the confirmation of a floor layout. Claude is instructed to ask the user for it and never to take it from the account. The rule is "No name or role, no save": Claude asks again, and the machine rows keep the status `proposed` until one is supplied.